**Reviewing a tool entry meant for shell commands**

During code review, a Claude API request might show an entry for the shell tool that is named `terminal` and carries a hand-written `input_schema`. Both details are wrong for Anthropic's built-in option. The name has to be exactly `bash`, and the schema is not supplied at all, because it already lives inside Claude's model and cannot be changed. After the fix, only `type` and `name` remain:

```python
tools=[{"type": "bash_20250124", "name": "bash"}]
```

This two-field form is how the bash tool is declared.